# Troubleshooting computer use loops with `computer_toolset_20260801`

These entries cover applications that use Claude's computer use toolset with a supporting model such as Claude Opus 5.6 (`claude-opus-5-6`). The agent loop is the program that repeatedly calls the Claude API, runs the actions Claude requests and returns the results.

**The loop stops early after bash or the text editor tool is added.**
A loop built for the toolset alone may use a helper that answers only computer use calls and may count a turn with no answered calls as task completion. A turn made up only of bash or text editor calls then looks finished. Handle the `tool_use` blocks of every declared tool in the same pass.

**The loop exits while Claude is still requesting actions.**
Check the iteration limit. A loop ends either when Claude replies without requesting tools or when the maximum iteration count is reached, and Anthropic's Python example sets `max_iterations` to 10 by default. The limit exists to prevent endless loops and the unexpected API costs they could cause, so adjust the value for longer tasks and keep a cap in place.

**Some turns contain nothing but a screenshot request.**
A batch action is a group of calls returned in one response. Claude Opus 5.6 and other models on this toolset typically close a batch with `screenshot` to check the outcome. When a batch lacks it, add a screenshot as an extra `image` block on the batch's final `tool_result`. Claude gets the current screen at once, and the additional round trip disappears.

**The reference implementation isn't using the toolset.**
In `computer-use-demo`, from the `anthropics/claude-quickstarts` repository, choose a model that supports `computer_toolset_20260801`. Then pick that toolset in the web interface's sidebar, under **Tool Versions**.